**The Contact Center Web Reference Map in the Zoom plugin**

The Web Reference Map is a reference file in the contact-center skill of the Zoom plugin, a Claude plugin for planning, building and debugging Zoom integrations. The plugin lives under `partner-built/zoom-plugin` in Anthropic's knowledge-work-plugins GitHub repository. The map lists the APIs, events and methods of Zoom Contact Center on the web, covering four areas: the Contact Center App engagement APIs, the Campaign SDK, the video client and Smart Embed. Its path in the repository is:

```
partner-built/zoom-plugin/skills/contact-center/web/references/web-reference-map.md
```